# How to Bring Skills and Custom Commands in Line with Claude Code 2.1.19

These steps are for authors who wrote skills or custom commands before Claude Code 2.1.19. They cover argument syntax, placement, session data and approval.

1. **Rewrite indexed arguments.** Version 2.1.19 changed the indexed argument syntax from a dot to brackets. Search each command for the old form and replace it.

   ```
   Old: $ARGUMENTS.0
   New: $ARGUMENTS[0]
   ```

2. **Use the shorthand where it reads better.** The same version added `$0`, `$1` and so on for accessing individual arguments in custom commands.

3. **Place skills near the files they serve.** Version 2.1.6 added automatic discovery of skills from nested `.claude/skills` directories. Discovery applies when working with files in subdirectories, so a subdirectory can carry its own skills folder.

4. **Reference the current session when the skill needs it.** Version 2.1.9 added a string substitution that gives skills the current session ID. Write it in the skill exactly as shown.

   ```
   ${CLAUDE_SESSION_ID}
   ```

5. **Consider a hook for extra context.** Also in 2.1.9, `PreToolUse` hooks gained support for returning `additionalContext` to the model.

6. **Check which skills skip approval.** Version 2.1.19 changed skills without additional permissions or hooks to be allowed without requiring approval. That change is limited to those skills, so note whether a skill declares extra permissions or hooks before expecting it to run unprompted.